**Q: `not_captured` vs. `stored_copy_unavailable`: aren't those two names for the same thing?**

They describe different situations. Both are values of `details.content_unavailable_reason.type`, the field that explains why a Safety Cases API request to read a flagged message returned no text (`details.content` is `null`).

* `not_captured` means that no copy of the message was stored.
* `stored_copy_unavailable` means that Anthropic can't return the stored copy.

So the first value says there is no copy at all, while the second refers to a stored copy that Anthropic is unable to give back. The next step is the same for both: investigate the message with your own logs, where you log message IDs.